Prerequisites for a Console Admin API key, the stored secret that manages a Claude Console organization, come in two parts. The creator must hold the admin role in a Claude Console organization; an individual Console account can't create the key. If the key will read the Compliance API's Activity Feed of organization-wide activity events, enable the Compliance API beforehand. A key created before the Compliance API was enabled can't read the feed, and the fix is to replace it with a new key.